A web operations engineer sees his company's domain name removed and then added again moments later in the activity log. He only remembers adding it a second time, and he worries that staff email domains were altered.

These Compliance API entries concern domain names that an organization intends to prove it controls, which are separate from its email domains. The feed at `GET /v1/compliance/activities` uses three types: `claude_directory_domain_added` when a name is added, `claude_directory_domain_checked` when control of it is checked, and `claude_directory_domain_removed` when it is removed.

The pair he saw is expected. When an organization adds again a name that it did not prove in the time allowed, the name is removed and added anew. The removal is recorded, and a `claude_directory_domain_added` record for the same name is created just after it.

```http
GET /v1/compliance/activities?activity_types[]=claude_directory_domain_added&activity_types[]=claude_directory_domain_removed
```